**Fixing queued messages and failed replies in the VS Code new look**

While Claude is busy, Arjun types a follow-up in VS Code and spots a typo after it is queued. Later a reply fails on a dropped connection, and he retypes the whole request.

The new look, the Claude Code VS Code extension's newer interface, handles both. Claude Code 2.1.334 (December 1, 2026) added to it:

- Remove, Edit and Send now for queued messages.
- A Try again button under replies that failed on a server error, overload or lost connection.
- Quote and Side question for text selected in a reply, as buttons, in the right-click menu and in the Command Palette.
- Mermaid diagrams in replies, with Show source and a button that opens them in an editor tab.
- "Turn off new look…" in the command menu.

Arjun uses Edit for the typo and Try again for the failure.